Knowing the ID of an archived dream is enough to read it, even though the default list no longer shows it. Dreams are asynchronous jobs in Claude Managed Agents (research preview, Claude API) that produce a cleaned-up memory store. A developer who wants a history that covers archived jobs too, perhaps because the IDs were never saved, has to ask the list call for them. The setting for that is `include_archived` with the value `true` (`includeArchived` in Java and PHP, `IncludeArchived` in C# and Go).